Telling an answer apart from a tool request in PHP is a type check on each block of `$message->content`. The messages come from the Claude API's tool runner (beta), created by calling `$client->beta->messages->toolRunner` with `maxTokens`, `messages`, `tools` and a `model` such as `Model::CLAUDE_OPUS_5_6` from `Anthropic\Messages\Model`. Text is read from a `BetaTextBlock`, while the name of the tool Claude called is read from a `BetaToolUseBlock`.

```php
use Anthropic\Beta\Messages\BetaTextBlock;
use Anthropic\Beta\Messages\BetaToolUseBlock;

foreach ($runner as $message) {
    foreach ($message->content as $block) {
        if ($block instanceof BetaTextBlock) {
            echo $block->text, "\n";
        } elseif ($block instanceof BetaToolUseBlock) {
            echo "[Tool call: {$block->name}]\n";
        }
    }
}
```